**Q: IT already allowed the Anthropic and Claude domains through our firewall, and the server connects to Claude Science fine. I figured that covered everything, but package installs fail. What's missing?**

Installing packages needs its own set of sites. The four connection hosts (`api.anthropic.com`, `platform.claude.com`, `claude.ai`, and `downloads.claude.ai`) aren't the whole list. To install packages on your own compute for Claude Science (beta) behind a firewall, also allow these:

```
pypi.org
files.pythonhosted.org
conda.anaconda.org
cran.r-project.org
github.com
*.githubusercontent.com
```

The last entry is a wildcard, so pass it to IT exactly as written. If your firewall can't allow these sites, connect the server over SSH instead.